**Avoiding re-derived decisions across packages**

When a monorepo change is fed to Claude Code one package at a time, Claude has to work out the reasoning behind the edits again for every package. A developer who wants the same decisions applied to a shared definition and to all the code that calls it can avoid this repetition by presenting both at once. That is the single-session approach: the shared edit and its call sites go to Claude together, as one whole change in one session.